Getting from a business need to working code and back to the business user is possible from the monday.com dashboard. Teams connect Claude there and plan and assign agent tasks, while execution by Claude Managed Agents happens in the customer's own environment. The ticket receives the results and updates first, and then the task passes to another agent or to a human reviewer. claude.com's August 2026 article calls this capability the Claude Coding integration.